Revealed, an account intelligence product for teams selling into healthcare and life sciences, can be connected to Claude. Once it is connected, according to its Claude marketplace listing, users can pull three things without leaving their workspace. The first is their buying-group map. The second is the latest change signals on their target accounts and on the people in those accounts. The third is a ranked set of next-best-action recommendations.